Deciding which suppliers may receive ITAR or export-controlled technical data is left to the person at the plant who owns that question. When restricted data of this kind falls within a sourcing request, Claude stops ahead of assembling anything, makes no judgment about supplier eligibility, and passes the issue to that owner. The instruction comes from `supplier-quote-request`, the skill in the Claude for Manufacturing plugin that builds RFQ packages asking suppliers to quote a part.